**Can last quarter's benchmark be reused?**

Months ago, an online bookstore compared several settings for its product-blurb writer on Claude Opus 5.5 and recorded the winner in a config file. Now that the store is switching to Claude Opus 5.6, an engineer proposes changing only the model name and keeping the recorded value.

The value in question is effort (`output_config.effort`), the main control for how much the model thinks. The old comparison doesn't transfer, because a given level doesn't produce the same amount of thinking on Claude Opus 5.6 as on Claude Opus 5.5.

The engineer should rerun the comparison on Claude Opus 5.6 with real blurb jobs. Begin at `medium`, the default, and test several levels, making sure `low` is among them. For each level, record three things: quality, tokens used, and cost per task. The config file then gets whichever level those results support.